**Recognizing and answering calls that need confirmation**

Some tool calls in a Claude Managed Agents (beta) session with async tools wait for the client's review. They can arrive as any of three events: `agent.tool_use`, `agent.mcp_tool_use`, or `agent.custom_tool_use`. The client continues to read the stream during its review and then delivers the decision in a `user.tool_confirmation` event. What marks such a call is the value `ask` in its `evaluated_permission` field, named `EvaluatedPermission` in the C# and Go SDKs and `evaluatedPermission` in the Java and PHP SDKs.